# Decision Guide: When to Commit, When to Open a PR, and What to Check

Anthropic's Commit Commands Plugin for Claude Code generates commit messages and pull request (PR) descriptions. Its README pairs that automation with checks for the developer to make. These situations show which command applies and what to review.

**The feature is still in progress.** Choose `/commit`, which the README recommends for routine commits during development. Look over the staged changes before committing. The README says that `/commit` avoids committing files with secrets, such as `.env` and `credentials.json`.

**A commit message has been drafted.** The README's guidance is to trust the automated message while still verifying that it is accurate. Expect it to follow conventional commit practices and to include Claude Code attribution.

**The changes are incomplete or untested.** Wait before running `/commit-push-pr`. The README advises making sure that all changes are complete and tested, and using the command when you are ready to create a PR.

**The branch is finished and holds several commits.** Choose `/commit-push-pr`. It analyzes every commit in the branch rather than only the latest one when it writes the PR description.

**The PR has been opened.** Review the generated description and edit it if needed. It should contain these elements:

- a summary of the changes, 1-3 bullet points long
- a test plan in the form of a checklist
- Claude Code attribution